After fetching the forecast Claude asked for, a walking-tour app overwrites the visitor's question with the forecast and resends a one-item conversation. The Claude Messages API expects the history to be extended instead. Following one tool call, the `messages` array of the next request has three entries in a fixed order: the original `user` question, an `assistant` message holding the first response's `content`, and a `user` message holding the `tool_result` block with the tool's output. This array comes from a `claude-opus-5-6` exchange:

```json
"messages": [
  { "role": "user", "content": "What should I pack for Lands End today?" },
  {
    "role": "assistant",
    "content": [
      { "type": "thinking", "thinking": "", "signature": "EosnCkYICxIMMb3L" },
      {
        "type": "tool_use",
        "id": "toolu_01T1x1fJ34qAmk2tNTrN7Up6",
        "name": "get_weather",
        "input": { "city": "San Francisco" }
      }
    ]
  },
  {
    "role": "user",
    "content": [
      {
        "type": "tool_result",
        "tool_use_id": "toolu_01T1x1fJ34qAmk2tNTrN7Up6",
        "content": "Morning fog, then sun. High of 64°F, wind 15 mph."
      }
    ]
  }
]
```

The `thinking` block in the middle entry stays although its text is empty.